**Worked example: finding advisor models and agent versions in `anthropic_beta_agent`**

An engineer uses the Anthropic Terraform provider, which is in public beta, and wants to know which advisor model and which saved agent versions a Claude Managed Agents agent refers to. The `anthropic_beta_agent` data source exposes this under its read-only `multiagent` attribute, which is null for a single-threaded agent and otherwise has two nested blocks, `coordinator` and `multiagent_20261001`.

The engineer starts with `coordinator`. Its `agents` list names the agents that the coordinator may spawn as session threads, and an entry takes one of two forms. An `advisor` entry carries `model`, a String holding the advisor model id. An `agent` entry carries `id`, a String, and `version`, a Number.

```text
multiagent.coordinator.agents.advisor   model (String)
multiagent.coordinator.agents.agent     id (String), version (Number)
```

Next comes `multiagent_20261001`, where the same kinds of values sit in separate places. The advisor model id is the `model` String in `advisor.enabled`, and that block contains nothing else. Saved agents that the agent can spawn as session threads appear in the `predefined_agents` list under `subagents.enabled`, where every entry has an `id` String and a `version` Number.

```text
multiagent.multiagent_20261001.advisor.enabled                       model (String)
multiagent.multiagent_20261001.subagents.enabled.predefined_agents   id (String), version (Number)
```

So the schema has two paths to an advisor model id, one as a list entry under `coordinator` and one as the single attribute of `advisor.enabled`. All of these values are read-only.